**Switching between local and URL images in LlamaIndex with Claude**

Moving from an image on disk to an image online requires swapping the loader and nothing about how the request is made. The March 2024 Claude Cookbook LlamaIndex multi-modal example reads a file with `SimpleDirectoryReader(...).load_data()`, later builds documents with `load_image_urls(image_urls)`, and reuses one `AnthropicMultiModal` instance for both:

```python
response = anthropic_mm_llm.complete(
    prompt="Describe the images as an alternative text",
    image_documents=image_url_documents,
)
```

Whichever loader produced them, the images reach `complete` in Python through the same keyword argument, `image_documents`.